Platform engineer Viktor runs Claude Tag sessions on runners inside his company's network, a setup called a self-hosted environment. An admin added connectors for internal tools, but Claude can't use them in those sessions.

In a self-hosted environment, Claude can use admin-added connectors only through a self-hosted Agent Proxy. This is a proxy the organization runs in its own network to carry the outbound traffic of those sessions. It asks Anthropic how to handle the requests it checks, adds credentials for the request's host, and forwards the request from the organization's network. It is separate from Agent Proxy, which Anthropic runs for Anthropic-hosted environments.

The self-hosted Agent Proxy is in public beta, and Viktor should check its documented limits before setting one up. What Claude reads and writes in a session still reaches Anthropic, with or without it.